If you open a Claude Managed Agents webhook delivery hoping to read a session's details, you will find only two kinds of information about the change: which type of event happened, and the IDs of the resources concerned. The resource's current state is absent, so the receiving code has to request the resource from the API by its ID before deciding what to do. This design, with an event type plus IDs and a follow-up fetch on receipt, is why these payloads are called thin.